`cleanupPeriodDays` sets how long a computer keeps Cowork (local mode) tasks. With the HIPAA configuration applied, an organization setting on Claude Enterprise plans for organizations that have a Business Associate Agreement with Anthropic, Claude Desktop deletes inactive Cowork tasks after that many days. The key belongs to Claude Code's managed settings and is not a Claude Desktop policy key, so administrators deliver it through Claude Code's managed settings even when members use only Cowork. Claude Desktop reads the value; the Cowork task itself does not.